**Q: I've always hand-written my tool loop in Go because the Anthropic SDK has no helper for it. Is that still the case?**

That stopped being true on 2026-02-19. Version 1.26.0 of the Anthropic Go SDK (anthropic-sdk-go) added `BetaToolRunner`, a client helper for automatic tool use loops. It is meant for the loop that you have been writing yourself, and it is available from 1.26.0 on.

The same release added a second feature on the API side: top-level cache control, also called automatic caching. An upgrade from 1.25.0 or earlier to 1.26.0 or later gives your Go code both `BetaToolRunner` and top-level cache control.